Terminal users of Claude Code 2.1.359 in third-party (3P) deployments began getting the skills and plugins of Claude Desktop with v20.24353.0 on 2027-01-05, when both use the same cloud account or gateway. Most remote connectors came along too in deployments that don't use the Enterprise Admin Console. An organization that doesn't want this edits Claude Code's managed settings; if none exist yet, "Add a key to Claude Code managed settings" is the guide to follow, since the first key can disable other policies. The keys to set are `disableClaudeAiConnectors` to `true`, and both `syncClaudeAiPlugins` and `syncClaudeAiSkills` to `false`.